**`/servername:promptname (MCP)` and `/mcp__servername__promptname`**

`/servername:promptname (MCP)` is how Claude Code lists a prompt exposed by an MCP server when you type `/` to view commands. A second form, `/mcp__servername__promptname`, also runs the prompt when typed. It begins with `mcp` and joins the parts with double underscores. For a server called `github` with a prompt called `list_prs`, the typed form is:

```text
/mcp__github__list_prs
```